A chat bot at a travel agency posts a message whenever a security sign-off changes in the agency's Claude organization. Its template reads "changed by {email}", which makes no sense when nobody touched anything.

The Compliance API's Activity Feed distinguishes the cases. An `org_security_control_attestation_updated` activity covers the organization's attestation, the value saved for a security control on the Security posture page. It records that someone recorded, changed, saved again, or cleared the attestation, or that the attestation ended automatically. The `actor` says which kind of change it was: a `user_actor` for a person, and a `system_actor` for an automatic change such as the `lapsed` action.

```python
def who(activity):
    actor = activity["actor"]
    if actor.get("type") == "user_actor":
        return actor.get("email_address")
    if actor.get("type") == "system_actor":
        return "automatic change"
    return actor.get("type")
```

With this Python helper, the bot names a person only when one acted.